Noor runs a small team that builds a cooking assistant with Claude. After a test run she has a spreadsheet of questions and Claude's replies, and her notes beside them read "fine", "meh" and "good, I think". She cannot turn those remarks into a verdict on the prompt.

What she is missing is the grader, the fourth step of a prompt evaluation workflow. A grader takes each question-answer pair and objectively measures the quality of Claude's response by assigning it a score, typically from 1 to 10. Noor feeds in every pair from her spreadsheet and gets a number back for each. In the Claude Academy example, three pairs go into the grader and come out scored 10, 4 and 9. Numbers like these can then be averaged into one measurement of her prompt.